A newspaper's platform team has handed out several keys for reading its Claude organization's records and now wants a table showing which key was used, and when.

Most calls to the Compliance API emit a `compliance_api_accessed` activity in the Activity Feed. Filter for that type, using a key with the `read:compliance_activities` scope:

```bash
curl --fail-with-body -sS -G \
  "https://api.anthropic.com/v1/compliance/activities" \
  -H "x-api-key: $ANTHROPIC_COMPLIANCE_ACCESS_KEY" \
  -H "anthropic-version: 2026-10-21" \
  --data-urlencode "activity_types[]=compliance_api_accessed" \
  --data-urlencode "limit=5000"
```

In client code, keep the activities whose `actor.type` is `api_actor` and read `actor.api_key_id`. That value attributes the access to a specific Compliance Access Key or Admin API key.

The table needs a caveat. Some Compliance API calls leave no activity in the feed, including calls that succeed, so an empty stretch does not show that nobody queried the data.